At dawn a fish market publishes the day's price list as a PDF, and a Java service hands it to Claude so that buyers can ask what is on offer. The list matters for 24 hours. The developer wants one upload call with a one-day lifetime, plus a console line showing the file's ID and when it lapses.

The Claude Files API covers this through `expiresInSeconds`; one day is 86,400 seconds, counted from the upload.

```java
import com.anthropic.models.files.FileMetadata;
import com.anthropic.models.files.FileUploadParams;
import java.nio.file.Paths;

FileMetadata temporary = client.files().upload(
    FileUploadParams.builder()
        .file(Paths.get("/path/to/doc.pdf"))
        .expiresInSeconds(86400L)
        .build());
System.out.println(temporary.id() + " " + temporary.expiresAt());
```

`expiresAt()` returns an `Optional`, which is empty for a file with no expiry. The code needs Java SDK 2.56.0 or later and sends no beta header. The lifetime can't be changed after upload, messages that reference the expired file fail, and the expiry is not a guaranteed-deletion control.